**Q: A teammate added our Claude API key to the worker's deployment config "so it can send tool results back." Is that needed?**

No, you can remove it. In Claude Managed Agents self-hosted sandboxes (beta), the environment key authorizes posting custom tool results, so the Claude API key stays off the worker host. In the Python SDK, read the key from `ANTHROPIC_ENVIRONMENT_KEY` and pass it as the client's `auth_token`:

```python
import os
from anthropic import AsyncAnthropic

environment_key = os.environ["ANTHROPIC_ENVIRONMENT_KEY"]
client = AsyncAnthropic(auth_token=environment_key)
```

The same value also goes to `EnvironmentWorker` as its `environment_key` argument. One exception applies: on Claude Models on Google Cloud (Anthropic managed), you write your own worker, and it uses Google Cloud credentials instead of the environment key.